**A click script for a brewery, but no agent yet**

A craft brewery logs fermentation batches in an old desktop program, and its developer has a script that clicks and types on a spare machine. She wants Claude to operate the program and wonders what is still missing.

Claude's computer use tool gives Claude screenshot, mouse and keyboard control, while the application runs every call in an environment it controls. A custom environment needs four parts:

1. A virtualized or containerized environment suitable for computer use with Claude.
2. Code that implements the tool's actions, which her script partly covers.
3. An agent loop that talks to the Claude API and runs the `tool_use` results through that code.
4. An API or UI through which user input starts the loop.

She still needs the virtual machine or container, the loop, and a way for brewers to submit a task.